# A PagerDuty Incident Timeline, Told in Log Entry Types

PagerDuty records activity as log entries, and each entry has a `type`. The endpoint reference of the `pagerduty-api` skill in Anthropic's `claude-tag-plugins` repository lists eleven values. The sequence below is an illustration of how they might appear for one incident, not a required order.

1. `trigger_log_entry`: the incident is triggered.
2. `assign_log_entry`: it is assigned.
3. `notify_log_entry`: a notification goes out. This type has `.channel.type`, which is `sms`, `phone`, `email` or `push_notification`.
4. `escalate_log_entry`: it is escalated.
5. `acknowledge_log_entry`: it is acknowledged. The list also includes `unacknowledge_log_entry`.
6. `responder_request_log_entry`: responders are requested.
7. `annotate_log_entry` and `status_update_log_entry`: it is annotated, and a status update is sent.
8. `snooze_log_entry`: it is snoozed.
9. `resolve_log_entry`: it is resolved.

## Fetching the entries

The paging/ack/resolve timeline of one incident comes from `GET /incidents/{id}/log_entries`, which accepts `is_overview` and `include[]`. `GET /log_entries` spans the entire account, with `since`/`until`, `team_ids[]`, `is_overview` and `include[]` (`incidents`, `services`, `channels`). `GET /log_entries/{id}` fetches a single entry. With `is_overview` set to true, only the high-level trigger, escalate and resolve entries remain.

## A timeline for a person

The API has no log-entries endpoint scoped to a user. Reconstructing what one user did takes two steps: list `/log_entries` over a time window, then filter the results on `.agent.id` on the client side.